**Q: Two agents worry me on Claude Managed Agents. One processes customer uploads and runs commands with a credential; the other browses the web and updates records. What should change?**

Each pairs text that outsiders can write with a tool that text could direct, and Claude Managed Agents (beta) guidance has a fix for each.

For the agent reading uploads (tickets and emails count equally), swap `bash` for a custom tool that does one thing and that your application runs. If `bash` truly has to remain, set its permission policy to `always_ask` so you approve each call.

For the agent that reads webpages or search results and can write files or change records, either turn off `web_fetch` and `web_search`, or limit them to sites you operate or trust.